An inventory controller at an auto parts wholesaler is caught between two colleagues. Sales wants shelves that rarely run empty, and finance wants less cash tied up in spare goods. She needs to know where to hold the buffer and what the promise to customers would cost.

That buffer is called safety stock: extra inventory held against uncertain demand or supply. Optilogic's Claude Marketplace listing says the product can "Place safety stock across your full network and see what it costs to hit a given service level." A service level is the standard of availability or delivery a company aims to meet. The capability works across the whole supply chain network, and it attaches a cost to the target, which is the figure both colleagues are arguing about. She adds Optilogic to Claude and signs in with a free or paid Optilogic account.